An admin who begins in the AWS Console and moves from there into the Claude Console has three stages ahead. Cloud resources come first: the storage buckets and the encryption keys. The middle stage enables the feature for a chosen workspace, and a check of the result closes the sequence. Together these stages make up the setup of Enterprise Frontier Safeguards (EFS), available in beta on Claude Platform on AWS.